**Shortening a conversation on Claude models with preserved thinking**

On Claude API models with preserved thinking, such as Claude Opus 5.6, Claude Sonnet 5.6 and Claude Haiku 5.5, changing what came before a thinking block can make the block invalid. A request carrying invalid thinking fails the prefix check and can get a 400 error. Trimming old turns is such a change, so the method matters.

On-demand compaction is the route that keeps recent turns together with their thinking. The API writes the summary and returns it as a compaction block. The application places that block first in `messages` and removes the messages it summarizes. Compaction has its own conditions for kept thinking, and the request has to meet them.

An application that writes its own summary, or simply cuts older turns, pays with the reasoning in the turns that remain. It must either strip the thinking from those turns or send `"drop_block"`. Every later cut invalidates the kept turns' thinking once more, which favors a few large cuts over frequent small ones. When the goal is only to clear old tool results, context editing is the feature to use.

Omitting thinking follows rules of its own. Each block records the block it was produced after, so the oldest blocks, the newest blocks or the whole set can go, while a hole in the middle invalidates everything later. Thinking blocks that sit next to each other in a turn, with no other block between them, are checked as a group and stay or go together. Omitted reasoning is lost to Claude, and an omitted block should not return in later requests. A turn whose tool call is still open should keep its thinking, so that Claude completes the round with its reasoning.